"Done!" is what a laundromat's machine-status service types into the chat, as an ordinary message, each time it finishes a file change that Claude requested. Nothing in that word says which request it answers.

For Claude's text editor tool on the Messages API, the outcome travels in a `user` message that holds a `tool_result` block. A successful `str_replace`, the command that swaps one string for another, is reported like this:

```json
{
  "role": "user",
  "content": [
    {
      "type": "tool_result",
      "tool_use_id": "toolu_01PqRsTuVwXyZAbCdEfGh",
      "content": "Successfully replaced text at exactly one location."
    }
  ]
}
```

The value of `tool_use_id` is a copy of the `id` on the `tool_use` block in which Claude asked for the edit. In an exchange with `claude-opus-5-6`, this report was followed by a final message explaining the fix. The service should confirm a single match before writing the change.